Changing a region in Zoom Contact Center has an unusually spelled scope in the Zoom plugin's granular OAuth scopes reference, which Anthropic's knowledge-work-plugins repository hosts. The Update a region endpoint is listed with "udpate" where "update" would be expected, giving `contact_center:udpate:region:admin`. The neighboring region operations are spelled normally: creating one uses `contact_center:write:region:admin`, fetching one uses `contact_center:read:region:admin`, deleting one uses `contact_center:delete:region:admin`, and listing them all uses `contact_center:read:list_regions:admin`.